A kiosk in a hotel lobby answers guests' questions about nearby restaurants, word by word. Partway through, the text stops for a moment, and the kiosk's home-made watchdog restarts the request.

The silence is expected when Claude's web search tool is used with streaming in the Messages API: there is a pause while the search runs. A streamed search turn can go like this:

1. `message_start` opens the message.
2. A text block carries Claude's decision to search.
3. A `server_tool_use` block named `web_search` starts.
4. The query streams in.
5. The stream pauses while the search runs.
6. A `web_search_tool_result` block delivers the results.
7. Claude's response follows, with citations.

The kiosk can show "Checking online" at step 3, hold the watchdog, and clear the notice at step 6. Citations to the original source must be included when API outputs are displayed directly to end users.